**Worked example: offboarding an engineer who used Claude Managed Agents on Google Cloud**

Priya is leaving a team that uses Claude Models on Google Cloud (Anthropic managed). Through it she ran Claude Managed Agents, which offers sessions plus beta features such as scheduled deployments, cloud and self-hosted sandboxes, GitHub access, memory stores, vaults and session budgets. Her identity created one session that is still active and one scheduled deployment that runs nightly.

Marco, the administrator, revokes her Google Cloud access in the morning. He knows that this doesn't end either piece of work. For Managed Agents on this offering, access is verified at creation time only, so the active session carries on without interruption.

His next move is a review of every session and deployment that Priya's identity created. He would do the same review after rotating a service account.

He handles the session first. Marco sends it a `user.interrupt` event and is careful to send no `user.message` event after that. He waits until the status reads `idle`. The team has no further use for the session, which leaves him the choice of archiving or deleting it, and he archives it.

The nightly deployment comes second. Left alone, it would run again that evening, because a scheduled run involves no fresh check of the creator's access. Marco has three ways to stop it: pausing, updating or archiving. The team hasn't decided whether the job is still useful, so he pauses it and puts the question on the agenda of their next meeting.